A renewals tracker with flagged risks made from a folder of contracts, a client deck assembled from call transcripts and pipeline data, and a variance memo drafted after reconciling a quarter's spend are the jobs Anthropic used to illustrate business operations and content creation. On July 7, 2026, Anthropic said those two categories were the largest and accounted for roughly half of all usage of Claude Cowork, its product for handing tasks to Claude.